**JSON to JSON Schema converter**

A JSON to JSON Schema converter is an online tool that analyzes sample JSON data and generates a schema from it automatically. Many free ones can be found by searching for "JSON to JSON Schema converter". To produce a tool's schema for Claude on Amazon Bedrock, a developer pastes in JSON containing sample values for the function's arguments and lets the converter generate the structure. Any `$schema` declarations in the output should be removed, since they are not needed.